Artifact gap is one of five root-cause buckets for failures that remain when hill-climbing a Claude-powered app against a fixed eval. It applies when the model never had the fact it needed, and its tell is a transcript that shows the model guessing or searching. The artifact is whatever is being tuned from round to round. Since the analyze -> apply -> run loop is built for this kind of failure, the right response is to keep going with content rounds.